A platform engineer, Mei, has written small Bash commands that her organization distributes as hooks inside a plugin. The company is now extending Claude Desktop on third-party (3P), the standard app plus a managed configuration for third-party inference, to a sales team on Windows laptops that have never had developer tools installed. She wants to know whether her commands need anything extra there.

They do. On Windows devices running Claude Desktop on 3P, a hook command written for Bash needs Git for Windows on the device. The requirement matters when the Windows devices have hooks in plugins or in Claude Code managed settings, so Mei reviews both places for Bash commands before the rollout. Since her plugin's hooks are written for Bash, she asks IT to put Git for Windows on the sales laptops.